Dana, an event planner, works with @Claude in two Slack channels that each have their own settings: one for a spring conference and one for a charity gala. She assumes that what @Claude has stored in memory for the conference will be available in the gala channel. The config-guide skill in Anthropic's claude-tag-troubleshoot plugin says otherwise. Each of those channels has a channel agent scope, an overlay that applies to exactly one channel, and memory is per agent scope and never inherited. Every agent scope has its own isolated memory store. The gala channel's scope does not share the conference scope's store, and it does not receive memory from the workspace agent scope or the org-level agent above it either. Memory differs here from fields such as skills, which do pass down from parents.